**Breakpoint (Claude API prompt caching)**

A breakpoint is the marker that declares which part of a Claude API request is the static prefix for prompt caching, the feature that reuses already-processed tokens across calls. It is placed after the static content. In Anthropic's Python SDK, a `cache_control` marker on a system prompt block sets one explicitly:

```python
system = [{"type": "text", "text": SYSTEM_PROMPT, "cache_control": {"type": "ephemeral"}}]
```

The content covered by the breakpoint has to stay unchanged between calls for the cache to be read.